**Q: I'm new to the Anthropic Terraform provider. What can I put inside `data_residency` on a beta workspace?**

A: The `data_residency` block of `anthropic_beta_workspace` has three arguments, and each is optional:

- `allowed_inference_geos` (List of String) lists the permitted inference geos.
- `default_inference_geo` (String) is the geo applied when requests omit the parameter.
- `workspace_geo` (String) is the geographic region for workspace data storage.

This configuration writes out the defaults that apply when the block is omitted:

```terraform
resource "anthropic_beta_workspace" "example_beta_workspace" {
  name = "Workspace Name"
  data_residency = {
    allowed_inference_geos = ["unrestricted"]
    default_inference_geo  = "global"
    workspace_geo          = "us"
  }
}
```

Removing `data_residency` from the configuration later keeps the current value.